Suppose a developer wants to build their own automation with Claude, and it will not run in GitHub Actions. The Claude Code GitHub Action is not the match, because that action operates within repository workflows. The tool for custom automation beyond GitHub Actions is the one that the action itself is built on: the Claude Agent SDK.